Two to three sentences is the length allowed for describing each risk in an initiation report, and the pattern shown for the first company risk adds quantification where possible plus mitigating factors. The report lists 3-5 risks specific to the company, such as "Customer Concentration" or "Execution Risk on Product Roadmap", and 2-4 industry or market risks, such as "Regulatory Uncertainty" or "Intense Competition". These counts come from Investment Risks in the initiating-coverage skill's report template, in Anthropic's anthropics/financial-services repository.